An online retailer's coding agent fixes failing storefront tests overnight. When a turn gets cut short by the length limit, the pipeline submits whatever changes exist so far, on the hope that the work was mostly finished.

Anthropic's measurements of the output cap (the per-turn token ceiling) suggest that hope is usually misplaced. On its internal repository-task benchmark, attempts ended by a 16,384-token cap seldom passed:

- Claude Opus 5.5: 1 of 66 ended attempts passed.
- Claude Fable 5.1: 9 of 117 passed.
- Claude Fable 5.2: 20 of 226 passed.

For comparable repository work on these models, the retailer should treat a capped attempt as a probable failure instead of shipping it. Raising the cap is the change to test: 64,000 tokens, the next level Anthropic measured, cut off no Claude Opus 5.5 attempt.